A plumber is under a sink when a restaurant manager writes in about a burst pipe that needs fixing today. If any alert reaches him, he has seconds to read it and no time to weigh choices.

In the speed-to-lead skill of Anthropic's Small Business plugin, an urgent inquiry like this is a Hot lead. Claude uses the identical reply structure that a Qualified lead gets. Two things change: a human is told immediately, and the ask becomes more direct.

The human is told through a routing message to the owner. In the skill's worked example, it names the lead and company, states the problem (no cooling on a 40,000 sq ft commercial floor, needed the same day), and closes like this:

```
→ Call 503-555-0142 now.
```

The skill requires that ending: one instruction, not a summary and not a set of options.